**Turning long reading into a short version**

When an article runs long, a document is too lengthy to read in full, or a conversation has stretched on, a concise summary solves the problem. Producing such summaries is something Anthropic's Claude is great at. News stories fall within its range as well, and so does material as long as a book.